**Q: I switched on a capability in a Claude Enterprise custom role, yet the people with that role still can't use it. What did I miss?**

Look at the organization-level setting first. On Claude Enterprise plans, any setting governed by role-based access control (RBAC) has two switches, one for the organization and one in the role, and a member gets the capability only when both are on. A role grant does nothing for a feature that is toggled off for the whole organization. Review the current state in Organization settings > Capabilities, and keep in mind that enabling a feature there takes the Owner role. If both switches are already on, allow up to 15 minutes for a role change to apply, and have members refresh their browser.